An office manager at a small architecture studio wants Claude to repeat an onboarding request reliably, but he is unsure how much detail to give. Claude can turn a request into a skill, a saved set of instructions for one task, and the message asking for it can spell out the name, the inputs, the source files, the handling of gaps, citations and assumptions, and the forbidden actions. This example, sent in the same chat as the original request, covers them all:

> Turn this request into a skill called first-week-plan. It should ask for the new hire's name, role, location, and start date, build the plan from our onboarding template, the hiring manager's notes, and the leave addendum for that location, mark anything still to confirm, cite the files it used, and list assumptions at the end. It should not send invitations or messages.

He saves the skill once Claude finishes.